**How computer and browser tool versions treat large screenshots**

`computer_toolset_20260801` (computer use) and `browser_toolset_20260801` (browser use) reject a screenshot that exceeds the image limits when it is returned to the Claude API as a `tool_result`; they do not resize it. Earlier computer tool versions downscale it like any other image. The limits are 2576 px and 4784 visual tokens on Claude 4.7 and later models, and 1568 px and 1568 tokens on others. With any version, resize the screenshot first and scale Claude's coordinates back to your screen.